Graduate student Hyun-woo keeps a separate Claude chat for each chapter of his thesis, but the titles don't match his chapter numbers. His workaround has been a sticky note on his monitor listing which chat belongs to which chapter.

The sticky note can go, because Claude's consumer products, such as Claude Free, Pro and Max, let him rename a conversation. On his Claude Pro account, Hyun-woo navigates to the conversation, clicks its name at the top of the screen, and selects "Rename" from the options that appear. He can then call it something like "Chapter 3: Methods" and repeat the process for the other chats. The same set of options also includes "Delete", so he takes care to pick "Rename". Commercial products such as Claude for Work and the Anthropic API are covered by separate instructions.